"Start with super users" is the first rollout step in Anthropic's article "How to scale agentic coding across your engineering organization." It means beginning with a pilot group of 20-50 developers who already use AI-assisted tools. The group validates the technology against the organization's codebase, identifies useful workflows and develops internal expertise for broader adoption. Members also document the patterns they discover, both what works and what doesn't, before access expands more broadly.